**We run some things in Kubernetes and some on plain Unix boxes. How do I work out the SPIFFE ID for each Claude federation rule?**

Fill in your node group's template in Idira Secure Workload Access (SWA). The defaults differ by platform:

- **Kubernetes:** `spiffe://<trust-domain>/<node-group>/ns/<namespace>/sa/<service-account>`
- **Unix hosts:** `spiffe://<trust-domain>/<node-group>/workload/<identifier>`

One detail matters in the file-based Workload Identity Federation setup, where spiffe-helper keeps the SWA token in a file for the Anthropic SDK. SWA identifies spiffe-helper itself, so use the values for where spiffe-helper runs. In Kubernetes, that means the pod's namespace and its Kubernetes service account, giving an ID such as `spiffe://prod.example.com/k8s-nodegroup/ns/my-namespace/sa/my-service-account`.

These are only defaults. IDs built from a custom template, or containing a pod or container name, are special cases to review before setup.